A freelance developer is writing the storage side of a note-keeping agent for a small genealogy business. Before testing it, he wants to see which file operations an agent performs on its notes in a real session.

The Claude API's memory tool lets an agent keep notes in persistent external storage under `/memories`. In the Claude Cookbook's run with clearing, compaction and memory all active (March 20, 2026), the research agent used three memory commands. It called `view` on the `/memories` directory at the start and later on the file `/memories/batch1_notes.md`. It called `create` three times, for `batch1_notes.md`, `batch2_notes.md` and `comparative_summary.md`. Near the end it called `str_replace` to update `/memories/comparative_summary.md`.

Those are the commands this one run happened to use. On the client side, the developer can also track file sizes to prevent unbounded growth and validate against path traversal.